**Our authorization server's IP isn't in a private range. I figured I'd put just that address in `upstream.allowed_ips` on the Claude Enterprise MCP tunnel proxy, on top of the defaults. Safe?**

Not as the only entry. The proxy allows the RFC 1918 private ranges by default, and setting `upstream.allowed_ips` replaces that default. Since every route shares the proxy settings, the list has to include the ranges that your other servers use.

For the authorization server itself, add the narrowest range that covers its address. The setting is `allowed_ips` nested under `upstream`. It goes under `gateway.config` in chart values, or in `config/mcp-proxy.yaml` on Docker Compose. An address already inside the allowed ranges needs no change here.